**Q: I tried `response := client.Messages.New(params)` against Claude and Go rejected it. What is the call supposed to look like?**

Two things are missing: a context argument and the second return value. In the Claude API Go SDK, `client.Messages.New` takes a context first and an `anthropic.MessageNewParams` struct second, and it returns both a response and an error:

```go
response, err := client.Messages.New(context.Background(), anthropic.MessageNewParams{
    Model:     "claude-opus-5-6",
    MaxTokens: 16000,
    Messages: []anthropic.MessageParam{
        anthropic.NewUserMessage(anthropic.NewTextBlock("Explain tides in two sentences.")),
    },
})
if err != nil {
    log.Fatal(err)
}
```

The basic pattern checks `err` straight away and stops the program with `log.Fatal(err)` on failure. Only after that check should the code touch `response`, whose `Content` field holds the reply from Claude Opus 5.6 as blocks.